A district technology lead is reviewing a lesson-planning tool for teachers. She wants to know whether it looks up official standards when a standards database is connected, and what it does when none is.

For the `k12-lesson-plan-creation` skill in the GitHub repository anthropics/k12-teacher-skills, the file `learning-commons-kg.md` answers the first part. It gives one call sequence per subject for the Learning Commons Knowledge Graph, which Claude reaches through a connector that provides academic standards across all 50 states. Step 2 of the skill uses the file only when the Knowledge Graph tools are available. When they are connected, calling them is mandatory, and the file labels not calling them "a critical failure." When the tools are missing, the file is skipped entirely, and the fallback written in Step 2 of the skill's SKILL.md applies.